On Amazon Bedrock, where Claude Managed Agents is in beta, an agent whose custom tools all leave `permission_policy` unset produces custom tool call events with no permission outcome recorded. At least one of the agent's custom tools has to set a policy for the outcome to appear. The field in question is `evaluated_permission` (`evaluatedPermission` in Java and PHP, `EvaluatedPermission` in C# and Go) on the `agent.custom_tool_use` event.